`created_at`, `updated_at` and `archived_at` are read-only String attributes of the `anthropic_service_account` data source in the Anthropic Terraform provider. They track the lifecycle of a service account, a named non-human identity within the caller's organization.

```
- `archived_at` (String) If set, this service account is archived.
- `created_at` (String) When this service account was created.
- `updated_at` (String) When this service account was last updated.
```

The first two named above give the creation time and the time of the last update, and `archived_at` signals an archived account when it is set.